A hackathon is over, and its organizer wants to tear down the demo agent that she created on Amazon Bedrock. Terraform refuses to remove it.

The cause is `deletion_protection`, an argument of the `anthropic_beta_bedrock_agent` resource in the Anthropic Terraform provider, which manages Claude Managed Agents agents. It defaults to `true`, so it is active even though she never wrote it. While it is `true`, Terraform refuses to destroy or replace the agent, operations that archive it.

The order of steps matters. She adds this line to the resource and applies that change first:

```terraform
deletion_protection = false
```

After that apply, she can destroy the agent. The same preparation is needed for a replacement, such as the one caused by changing `execution_identity`.